**Q: Advisor tool pairings for the 5.2 models. Which combinations are legal? Claude Opus 5.5 used to advise my Claude Fable 5 agent.**

With the advisor tool, which is in beta, the executor is the main model that uses the tool and the advisor is the model it consults. When the executor is Claude Fable 5.2 or Claude Mythos 5.2, the advisor's `model` has exactly two valid values: `claude-fable-5-2` and `claude-mythos-5-2`.

Your old pairing won't carry over. A Claude Fable 5 executor accepts advisors such as Claude Fable 5 and Claude Opus 5.5, but a Claude Fable 5.2 executor returns a 400 error for them. Update the advisor's `model` in the same change that updates the executor's. Claude Mythos 5.2 is available only to organizations verified through Anthropic's verification programs.